**Worked example: reading mentions and a failed request in Claude Code events**

An engineer running Claude Code v2.1.232 with OpenTelemetry log export submits a prompt that `@`-mentions a source file, a directory, and another of her own Claude Code sessions. All three mentions resolve and are logged.

Her backend shows three `claude_code.at_mention` events:

| `mention_type` | `success` |
|---|---|
| `"file"` | `"true"` |
| `"directory"` | `"true"` |
| `"peer"` | `"true"` |

`success` is `"true"` or `"false"` according to whether the mention resolved. The `"peer"` row marks the mention of her other session, and that value requires v2.1.232 or later. The two remaining types are `"agent"` and `"mcp_resource"`. Had the prompt contained 120 MCP resource mentions, one read of it would have logged at most 100 events of that type, while the other 20 mentions resolved without an event. Agent mentions have their own cap of 100.

Suppose the API request then fails on every one of several attempts. Because more than one attempt was made, Claude Code logs a single `claude_code.api_retries_exhausted` event, emitted alongside the final `api_error` event. She reads its attributes in turn:

- `model` names the model used, and `speed` is `"fast"` or `"normal"`.
- `error` is the final error message.
- `status_code` is a numeric HTTP status, omitted for non-HTTP errors.
- `total_attempts` counts the attempts made.
- `total_retry_duration_ms` is the total wall-clock time across all of them.